A revenue operations lead has a business review next week, and the finance team wants to know whether the prospecting tool her reps use has anything to do with the deals that closed in Salesforce. The roi-attribution skill is built for that question. It belongs to the Common Room plugin, found in the partner-built folder of the anthropics/knowledge-work-plugins GitHub repository, and it links rep activity in Common Room to Salesforce outcomes: opportunities, pipeline and closed won.

The skill works in a set order. It first agrees her company's definitions with her: stages, opportunity types, amount, the match rule and timing. After that it counts the outcomes and attributes them to rep actions where the data allows. It can also save the attributed accounts as a segment in Common Room.